An automated test suite that calls Claude on every commit runs in CI, away from any developer's own computer. A production server backed by an identity provider is in a similar position. Both need a way to authenticate to the Claude API that suits where they run, and either may need an access token if it sends plain HTTP requests. The method that Anthropic points to for CI and for servers with an identity provider is Workload Identity Federation, which can supply that access token.